Thirteen tools make up one Claude marketplace plugin's tool list, and most can be grouped by name prefix. Four begin with `protocols_`: `protocols_analyze`, `protocols_get_content`, `protocols_get_metadata`, and `protocols_list`. Three pairs follow: `isometric_docs_get` and `isometric_docs_list`, `openapi_documents_get_object` and `openapi_documents_list_objects`, and `skills_get` and `skills_list`. The remaining three are `how_to`, `me`, and `submit_feedback`. All 13 belong to the Isometric plugin for Claude.